**Scan the whole set, then read each input**

Approving test cases for a Claude-powered app takes both a quick view across the set and the full wording of each input. One markdown document serves both needs. Its top holds an overview table whose columns give each case's `id`, `tags` and `expected` value, plus a path when a file is attached. Below that, one section per case shows the input text inside a fenced block. This table-then-sections layout is the default review file in the `/claude-api build-eval` workflow.